**Self-correction: draft, review, refine**

Self-correction is the pattern used most often in prompt chaining, which means running one task as a sequence of Claude API calls. It has three steps:

1. Claude generates a draft.
2. Claude reviews the draft against criteria.
3. Claude refines the draft based on the review.

Every step is a separate API call. That separation gives your application a point between steps where it can log the result, evaluate it, or branch.